**Q: In a Claude Code mod test, I want to inspect state partway through a dispatch. I believe `clock.settle()` lets me do that without moving time forward. True? And can I simulate clicking a button?**

True on the first point. In a test for a mod (a Claude Code plugin whose behaviour lives in a hooks module), you see what a dispatch does before it answers in three steps: start it without awaiting it, run `await clock.settle()`, then look. The clock, which `mock.clock(on)` from `claude-code/testing` mocks, stays where it was.

Clicks are covered too. `$.ui.press({ plugin, key })` presses a `Button` that the test rendered, as a click in the terminal does.